Two colleagues building a catering company's menu-costing agent disagree. They send model calls through Microsoft's platform, and one believes that picking the right hosting arrangement there leaves Microsoft's terms as the only ones in play.

The agent runs on self-hosted Claude Managed Agents with Microsoft Foundry as the inference provider, the service that answers the server's model calls. The server connects to Microsoft Foundry, not directly to Anthropic, but Anthropic still operates the model and processes the calls.

Under both of Foundry's hosting options, Anthropic's [data use terms](https://www.anthropic.com/legal) apply to the model calls. Microsoft's terms also apply to the company's use of Foundry. Both sets hold whichever option the team picks. Some models also have their own data retention requirement, which applies wherever they're offered, so they should check the model that they select.